**`bedrock-mantle:` actions in a Mantle `403`**

A `bedrock-mantle:` action is an AWS IAM action that can be named in a `403` error returned to Claude Code by the Mantle endpoint of Amazon Bedrock. Checking for a named IAM action is the first step in fixing such a `403`. If the error names a `bedrock-mantle:` action, grant that action to your IAM identity. An error with no action in it has a different cause: given valid credentials, your AWS account lacks access to the requested model.